Finance at a large translation agency pays Anthropic by invoice for its API usage. The agency's engineers, who are building a subtitle tool whose clients will fund their own Claude requests, have been batching small edits to avoid waiting for approval each time.

Their billing arrangement makes that unnecessary. When Anthropic invoices an organization for its API usage, which is called invoiced billing, Anthropic doesn't review that organization's Linked billing app when it's published. After the app is live, no change starts a review either, including changes to the name, logo, homepage, or redirect URIs that would start one for other organizations. The engineers can plan publishing and later edits in the Claude Console without a review period. Linked billing belongs to Claude Platform OAuth, a beta service whose endpoints, parameters, and behavior can change.